At her keyboard, a developer chats with her museum gift-shop restocking agent without trouble. She then delegates the same check to a coding assistant whose shell runs one command, captures the output and exits, with nobody typing.

The chat command is the obstacle. With self-hosted Claude Managed Agents, `ant beta:sessions connect` needs an interactive terminal. Without one, the exchange splits into two `ant` CLI commands: `ant beta:sessions:events send` delivers the message to the session, and `ant beta:sessions:events list` reads the reply from the session's past events.

Because the assistant's shell forgets variables between commands, each of those calls needs `ANTHROPIC_BASE_URL` and `ANTHROPIC_API_KEY` set again, pointing at her server and holding its server API key. Without them, `ant` calls the hosted service instead of the server on her machine.